**How can I see through the API which Claude Academy courses the people in my organization are taking and how far along they are?**

Use the Claude API's List Academy Enrollments endpoint. It is a GET request to this path:

```
GET /v1/organizations/academy/enrollments
```

The endpoint lists the Academy Enrollments that belong to the members of your organization. An Academy Enrollment is the record that ties a person to a course, and each one in the list shows the progress of one member in one Claude Academy course. Reading through the returned enrollments therefore tells you, course by course and member by member, where people in the organization stand.